Verdicts from Inference hooks, a Claude Enterprise feature, have a defined scope: governed requests and covered files. Governed requests are the inference requests behind a user's conversation or session, so model calls made by features such as hosted Claude Security scans (beta) fall outside it. Covered files are those handled by file checks, a beta capability that examines files members upload on claude.ai. File checks don't cover every upload or every way that content reaches Claude.